**Recipe: a two-script toolkit for a self-hosted environment**

Two small Python SDK programs cover the queue statistics and stop calls for self-hosted workers in Claude Managed Agents (beta, header `managed-agents-2026-04-01`). Run both from operations tooling with your organization API key, away from the worker host, because `ANTHROPIC_API_KEY` set on that host is exposed to agent tool calls.

**Script 1: look at the queue.** It needs only the environment ID.

```python
import os

import anthropic

client = anthropic.Anthropic()

stats = client.beta.environments.work.stats(os.environ["ANTHROPIC_ENVIRONMENT_ID"])
print(f"depth={stats.depth} pending={stats.pending}")
```

The response is a `work_queue_stats` object with four measurements:

| Your question | Field |
| --- | --- |
| Is there a backlog, and should the fleet grow? | `depth` |
| Has a worker stalled between claiming and acknowledging? | `pending` |
| How long has the oldest item waited? | `oldest_queued_at` |
| Are workers alive? | `workers_polling` |

**Script 2: stop one session.** This one also needs the ID of the work item, the queue entry for the session. Outside the worker host nothing sets `ANTHROPIC_WORK_ID` for you. Look the ID up with List Work Items, which takes the environment key as `Authorization: Bearer $ANTHROPIC_ENVIRONMENT_KEY` and refuses the organization API key, then set the variable.

```python
import os

import anthropic

client = anthropic.Anthropic()

work = client.beta.environments.work.stop(
    os.environ["ANTHROPIC_WORK_ID"],
    environment_id=os.environ["ANTHROPIC_ENVIRONMENT_ID"],
)
print(work.state)
```

Note how the arguments differ. In `stats`, the environment ID is positional. In `stop`, the work ID takes the positional slot and the environment moves to the `environment_id` keyword.